**`server.resources` with the Files API enabled**

`server.resources`, in the Kubernetes server values file for self-hosted Claude Managed Agents, sets the server's memory request and limit. Enabling the preview Files API means adding 1 GiB. If you begin from the chart's default memory, the result is:

```yaml
server:
  resources:
    requests: {memory: 2560Mi}
    limits: {memory: 7Gi}
```

Docker Compose deployments handle the same requirement with a check that the host has 1 GiB of memory to spare.